**Q: I updated my Claude Managed Agents agent with only a model id, expecting the other model settings to merge. Now my US pin is gone. What happened?**

`agents.update` replaces the `model` object as a whole and does not merge it. Sending `model` without `inference_geo` therefore clears the geography pin. To change the model id and keep the geography, restate the pin in the same call. In Python (`anthropic>=0.121.0`), where `client` is `anthropic.Anthropic()` and `agent_id` is your agent's id:

```python
BETAS = ["managed-agents-2026-04-01"]
MODEL = "claude-sonnet-5-5"

# Clears the pin
client.beta.agents.update(agent_id, model={"id": MODEL}, betas=BETAS)

# Restates the pin
client.beta.agents.update(
    agent_id,
    model={"id": MODEL, "inference_geo": "us"},
    betas=BETAS,
)
```

Reading `model.inference_geo` on the returned agent shows the result.